Nina's landlord used Claude to draft a move-out checklist and invited her to view the chat. She clicks the link in the email and gets the message "You need access," even though she has a Claude account and is signed in.

The likely cause is a mismatch between accounts. To open a Claude chat that someone shared with her, Nina clicks the link in the invite email and signs in with the address the invite was sent to. If the landlord invited her personal address while she is signed in under her work address, the chat won't open.

The "You need access" page displays the account she is currently using. Nina compares it with the address that received the invite and, if they differ, switches to the invited one.